Config files are written and certificates are in place on the Linux VM that will let Claude query a waste collection company's truck-route server. The engineer wants to know what remains before the containers can run, and in which order.

A Claude Enterprise MCP tunnel on Docker Compose (2.24 or later) needs its connect token on disk before launch. This is the credential that the tunnel client presents to Anthropic, and it goes in the file `data/connect-token` under the deployment directory. With that file stored, start the tunnel stack from the same directory:

```bash
docker compose up -d
```

Both the token path and the command depend on being in the deployment directory, so change into it first. Once the stack is up, a `relay authenticated` line in the `tunnel-client` log shows that Anthropic accepted the token.